**Q: `tunnel.connectTokenSecret` or `tunnel.tokenVersion`: which value do I touch to get a new connect token into a Helm install of a Claude Enterprise MCP tunnel?**

That depends on who writes the Kubernetes Secret that holds the token.

- **You create the Secret yourself:** make a new Secret with the new token, record the old name from `tunnel.connectTokenSecret`, set the new name there, and apply the change.
- **A secrets tool writes the token into the Secret:** keep the same Secret. Have the tool write the new token and confirm that the Secret holds it. Then set `tunnel.tokenVersion` to any new value and apply the change, which restarts the pods.

The tunnel client reads its token at startup, so both paths end with new pods. Wait until no old pod is left and each new one is Ready.